A localization specialist, Amara, asks Claude Code to check one very long translation file for inconsistent terms. The job depends on seeing the entire file together, and her habit has been to cut it into pieces by hand because it exceeds what Claude normally reads at once.

Claude Code 2.1.296 (October 9, 2026) added an `allow_large` option to the Read tool, the tool Claude uses to read files. With it, Claude can read a text file past the usual size limits in one call.

The option is meant for text files, and for cases where Claude needs the whole file and the context has room for it. It is an option on Claude's tool call, so Amara's part is to run 2.1.296 or later and explain that the check requires the full file. If the context lacks room, the option's condition isn't met.